Upload brand files is the way to fill in a Claude design system when the brand is kept in files: logos, fonts, a guidelines PDF, a token file, or a few finished slides or screens. Claude reads what is added and writes a first draft from it. Files showing the brand in use, such as finished decks and product screenshots, give Claude more to work from than a guidelines PDF alone. Design systems are in beta on Pro, Max, Ultra, Team and Enterprise plans, not Free.